A sales operations analyst asked for every demo slide shown in Zoom calls to be captured. The prototype saves plenty of faces and no slides at all. The developer checks the code and finds one handler, listening on the `video` event.

The slides are missing because Zoom RTMS treats screen share as separate from regular video. According to the media-types reference in the Zoom plugin for Claude, screen share arrives on its own `sharescreen` event with msg_type 16, whereas video uses msg_type 15. The two also have different bitmask values when media types are requested: Video is 2 and Screen Share is 4.

The fix is to include the value 4 in the requested media types and add a dedicated handler:

```javascript
RTMSManager.on('sharescreen', ({ buffer, userName, timestamp }) => {
  // buffer = JPG/PNG image or H.264 frame
  saveScreenCapture(buffer);
});
```